A logistics startup packages its route-costing script so Claude can run it through the Messages API. On the developer's laptop, the script fetches fuel prices from a web service and installs a helper library at startup. Run by Claude, both steps fail.

The script was uploaded as an Agent Skill, a folder of instructions, scripts and resources that extends what Claude can do. On the Claude API, Skills execute inside the code execution container, and that container has two limits that explain the failures. It has no network access, so a Skill cannot call external APIs. It also does not allow package installation at runtime, so only pre-installed packages can be used.

The route-costing Skill therefore has to work without the live web call and has to rely only on packages that the code execution tool already provides.